**Out of curiosity I scored a dummy that always picks the most common answer on my Claude multiple-choice eval, and it did far better than random. What does that mean?**

Your dummy is a majority-class baseline, and its result suggests an annotation artifact: a surface pattern that lets a trivial baseline score well without solving the task. Typical examples are question length, keywords and option order. When a majority-class baseline or a no-op baseline (one that does nothing) scores well above chance, the eval is partly measuring the artifact, so some of the model's score reflects the pattern too. For each set of cases, ask whether something that ignores the real problem could still earn points from those surface cues.